Forty franchise gyms share one class-booking agent definition, and only the name should differ per location. The developer's workaround is a `sed` step that rewrites the YAML file for each gym.

Anthropic's `ant` CLI makes that unnecessary, because it merges a JSON or YAML stdin body with flags. Where both set the same top-level scalar or array field, the flag wins, and an array flag replaces the body's array instead of extending it. `name` is a scalar, so this overrides it when creating the Managed Agents (beta) agent:

```sh
ant beta:agents create --name "Riverside Gym Desk" < gym-agent.yaml
```

Objects don't follow that rule. For an object such as `model` on `beta:agents create`, which side wins can depend on the `ant` version. If some gyms need another model, she removes `model` from the file and always passes `--model '{id: claude-sonnet-5-6}'` or the like, so it is never set in both places.